The pose buttons in the iOS Simulator pane of Claude Code Desktop fold an iPhone Duo simulator by hand. There are three of them, placed next to the rotate button, and holding the pointer over one shows its name: **Closed**, **Half open**, or **Open**. Clicking a button puts the device in that pose. Moving the pointer over the buttons also reveals a slider above them, which you drag to set an angle between the poses. The pane is in public beta on macOS, and iPhone Duo testing requires Claude Desktop v4.29.0 or later and Xcode 27.1 or later.